**Handling both result shapes after opting in to MCP tasks**

Once a Model Context Protocol client negotiates the Tasks extension, it cannot assume which shape comes back from a supported request. An ordinary tool result and a pollable task handle are both valid, so its code MUST cope with `CallToolResult` as well as `CreateTaskResult`. The rule differs for request types that tasks do not support: a task handle there MUST be treated as an invalid response. These requirements are those of SEP-2663 (created 2026-04-27), and the current MCP specification prevails if it differs.